**Pull request description: refusal fallback and a custom transporter for the PHP summarizer**

*Scope.* This service uses the Anthropic PHP SDK and calls the Messages API on Amazon Bedrock. The change touches two things.

*1. Declined requests.* A response with `stop_reason: "refusal"` means that the request was declined. We dropped the plan to hand-write a retry on a second model, since the SDK ships a refusal-fallback middleware. Middleware is code that the SDK runs around each HTTP request, and this one automatically resends a declined request to a fallback model. It does nothing until it is registered, so the change registers it at client creation. It acts on requests sent through the beta Messages client, and for that reason our calls now use `$client->beta->messages`. Reviewers from other teams know the same client as `client.beta.messages` (Python, TypeScript), `client.Beta.Messages` (Go, C#) or `client.beta().messages()` (Java). One limit remains: a streaming request can still hand us the refusal with no second send.

*2. Our own HTTP client.* PHP accepts a replacement through `requestOptions: ['transporter' => $httpClient]` when the client is created. If the sibling services copy this, Go uses `option.WithHTTPClient()` and C# sets `HttpClient`. The Ruby service cannot follow the pattern, because the Ruby SDK does not offer HTTP client replacement. Its `Anthropic::Client.new` takes a `proxy` option.

*Platform check.* On Amazon Bedrock, SDK middleware is Available for the Messages API with all models, and no other API is listed for it there. The same single entry applies to Amazon Bedrock (bedrock-runtime), Claude Models on Google Cloud (Google managed) and Microsoft Foundry.